With several browsers connected to Claude Code through the Claude in Chrome extension and none selected yet, Claude asks which one to use as a browser action begins. You can also make that choice yourself whenever you like. The same place covers checking the connection status, reconnecting the extension, and managing permissions. All four jobs are handled by typing `/chrome` in Claude Code.